**Lab exercise: adding streaming to two hand-built HTTP clients for Claude on Google Cloud**

You are given two clients that call Claude without an SDK. Identify each client's offering, then state the edit that makes it stream. The outlines show only where each value travels.

```text
Client A
URL ends:  .../invoke/v1/messages   (host claude.googleapis.com)
Header:    anthropic-version
Body:      model

Client B
URL ends:  .../publishers/anthropic/models/{model}:rawPredict
Body:      anthropic_version
```

**Client A.** The host `claude.googleapis.com` and the closing Claude API path identify Claude Models on Google Cloud (Anthropic managed); the full URL also includes your workspace ID. The other lines agree. This offering shares the Claude API's request format, which puts `model` in the request body and sends the version as the hyphenated `anthropic-version` header. To stream, add one field to the body:

```json
"stream": true
```

**Client B.** A URL ending in `:rawPredict` identifies Claude Models on Google Cloud (Google managed), which serves Claude from Agent Platform prediction endpoints. Here the model is named in the URL path, and the version rides in the request body as `anthropic_version`, with an underscore. Streaming has its own endpoint, so the edit is to the URL:

```text
.../publishers/anthropic/models/{model}:streamRawPredict
```

**Follow-up.** Which values trade places if Client A is ported to Google managed? The model moves out of the body and into the URL, the version moves out of the headers and into the body under its underscore spelling, and the streaming choice shifts from a body field to the `:streamRawPredict` endpoint.